**Q: A couple of people on our Claude Team plan keep running into their usage limits halfway through coding sessions. It's pretty disruptive. Is there any way to let them carry on?**

Yes, your organization can enable extra usage. It is available on Team plans and on seat-based Enterprise plans, and it allows team members to continue working after they have reached the usage limits included with their seats. It covers both Claude and Claude Code, so it helps in terminal sessions as well as in the apps. On the Team plan, Premium seats are another option, as they offer more usage for members with heavier workloads. Usage-based Enterprise plans, including self-serve Enterprise, work differently: they have no per-seat limits and bill consumption at API rates.